An empty view of Claude's reasoning during desktop automation is the default behavior: models that support the computer toolset (`computer_toolset_20260801`), Claude Sonnet 5 among them, leave thinking text out unless asked. That text is worth having, because coordinates generated through the computer use tool can be mistaken or hallucinated, and seeing the model's reasoning helps identify what went wrong. The setting that turns on summarized thinking output belongs on the thinking configuration and is `display: "summarized"`.